**A three-field summary of every agent**

The goal is one compact line per agent (agents are in beta on the Claude API), such as:

```jsonl
{"id": "agent_011CYm1BLqPX...", "name": "Docs CLI Test Agent", "model": "claude-opus-5-6"}
```

In the `ant` CLI, the field names are written as they appear on a single agent, since list commands evaluate the expression per item rather than on the surrounding envelope. Only `--format raw` changes that. The expression is a GJSON path, passed through `--transform`:

```bash
ant beta:agents list --transform "{id,name,model}" --format jsonl
```